An engineering manager is about to let his team contribute to anthropics/claude-tag-plugins, the GitHub repository of plugins connecting @claude to services such as Asana and Datadog. He asks whether one bad comment gets a person thrown out, or whether consequences come in degrees.

The repository's Code of Conduct sets four levels, called Community Impact Guidelines, which community leaders follow in determining consequences for any action they deem a violation. Level 1 is Correction, a private written warning for unprofessional or unwelcome behavior. Level 2 is Warning, for a violation through a single incident or series of actions. Level 3 is Temporary Ban, for a serious violation. Level 4 is Permanent Ban, for a pattern of violations. Each level pairs a description of the community impact with a consequence, which is how leaders match their response to what happened.